`client.beta().organization().claude_code().managed_settings().rbac_group_default()` is the beta resource in the Anthropic Rust SDK for the RBAC (role-based access control) group default of Claude Code managed settings. It has two methods on `/v1/organizations/claude_code/managed_settings/rbac_group_default`. `retrieve(RbacGroupDefaultRetrieveParams)` sends `GET`, and `update(RbacGroupDefaultUpdateParams)` sends `POST`. Awaiting either method returns `BetaClaudeCodeRbacGroupDefaultManagedSettings`.

```rust
// params: RbacGroupDefaultRetrieveParams
client
    .beta()
    .organization()
    .claude_code()
    .managed_settings()
    .rbac_group_default()
    .retrieve(params)
    .await
// returns BetaClaudeCodeRbacGroupDefaultManagedSettings
```